**Our config refers to Claude models by alias, but for reproducibility I'd like to record exactly which model each alias stands for. Do I have to keep that mapping by hand?**

No, the Models API resolves it for you. One of its jobs is turning model aliases into their canonical model IDs, so your deploy script can look up the alias and record the ID it gets back. The same API can query which models are available and validate model IDs, which helps catch a typo in your config before any prompt is sent. The Models API became available in the Claude API without a beta header on December 17, 2024, so it needs no beta opt-in.